The sandbox time limit of about 1 hour applies to self-hosted Claude Managed Agents on both Kubernetes and Docker Compose, and it cannot be changed by any setting. At the limit the sandbox stops, even partway through a turn. A new sandbox picks up the turn, usually starting within about 2 minutes on Docker Compose and within about 6 minutes on Kubernetes. No event tells your client about the switch.